The savings reported by the test rig for a spreadsheet-formula repair agent look slightly better than what its developer works out from Claude API usage, and she suspects a bug. The gap may be an accounting difference, since a harness can count cache reads and writes differently from how the API bills them. A measured frontier-hard cost search showed this. Its winner read -46% against the same model at high effort and -43% against the old-model baseline, with both arms costed from the eval harness's own token ledger. Re-priced as the API bills cached tokens, using exact token counts from the cache breakpoints, the reductions ran a few points smaller, about -40% against baseline. The arms compared like-for-like either way. She should price both arms on one basis and state which one.